**The `name` field of a Claude Code plugin agent**

`name` is a required field in the YAML frontmatter of a Claude Code plugin agent. The agent-development skill in Anthropic's plugin-dev toolkit describes it as the agent identifier, used for namespacing and invocation. Three rules govern the value: it is 3-50 characters long, it contains only lowercase letters, numbers and hyphens, and it starts and ends with an alphanumeric character.

```yaml
name: agent-identifier
```